**I deleted a session without archiving it. How do I see whether its volume is still around?**

For self-hosted Claude Managed Agents on Kubernetes, search the dispatcher's log, which can show sessions that appear deleted yet still have a volume:

```bash
kubectl -n cma logs deployment/cma-dispatcher --since=6m \
  | grep "could not check the claim's session" | grep "403 Forbidden"
```

The ID follows `session_id`. These lines are written every 5 minutes, so if yours is missing, wait 5 minutes and retry. When it is still absent, query directly:

```bash
kubectl -n cma get sandboxes -l anthropic.com/session-id=<session-id>
```

An empty result means the volume is gone, whereas a listed sandbox is a candidate for manual cleanup once you confirm the deletion. Outside GKE, write `sandboxclaims` for `sandboxes`.